An open-source maintainer named Rui committed configuration to his repository that cuts down the coding assistant's optional network traffic. When contributors work on the project in sessions that Anthropic runs in the cloud, the setting appears to do less than he intended, and he wants to understand why.

Claude Code 2.1.327 changed Anthropic-hosted cloud sessions to ignore more of a repository's flag and plugin delivery settings. Rui's setting is one that the release names. In those sessions, a repository's `CLAUDE_CODE_DISABLE_NONESSENTIAL_TRAFFIC` now acts at most as `DISABLE_TELEMETRY`. The effect of `DISABLE_TELEMETRY` is thus the ceiling for what the repository's variable can do there.

The scope is specific: the change concerns settings that come from the repository, and sessions hosted by Anthropic in the cloud. Any other flag or plugin delivery settings Rui committed may also be among those that such sessions now ignore.